**`ListMcpResourcesTool` output (Python Agent SDK)**

`ListMcpResourcesTool` returns a list, not a dict, which means `tool_use_result` holds a `list` for this tool. Each MCP resource gets one entry. An entry has the resource's `uri` and `name`, an optional `mimeType`, an optional `description`, and `server`, the server that provides the resource.

```python
[
    {
        "uri": str,
        "name": str,
        "mimeType": str | None,
        "description": str | None,
        "server": str,
    }
]
```